# Range checks on OEE in the daily-production-report skill

OEE (overall equipment effectiveness) is the product of three ratios. The `daily-production-report` skill in the Claude for Manufacturing plugin defines them in its reference file, `reference/oee.md`:

```
OEE = Availability × Performance × Quality
Availability = run time / planned production time
Performance = (ideal cycle time × total count) / run time
Quality = good count / total count
```

Before any of these figures is reported, the file calls for five sanity checks:

1. Each component lies within 0–100%.
2. The composite lies within 0–100%.
3. Total count equals good plus scrap plus rework.
4. Run time is not greater than planned production time.
5. Every asset in the plan appears in the output.

The first two checks concern range, and they are closely linked. When availability, performance or quality lands outside 0–100%, the skill instructs Claude to report the value as computed, together with the likely denominator cause. Clamping, which means forcing the number back to the nearest limit, is ruled out in two words: "Never clamp". The file's own illustration is an availability of 118%, which it treats as a finding about the schedule definition.

The composite check has no separate remedy, because the composite is only the three components multiplied together. According to the file, a composite outside 0–100% means that one of the components is wrong. An out-of-range OEE therefore points back to availability, performance or quality, which the skill requires to be shown separately in every report.